Late on a Sunday night, Hana writes a follow-up to a buyer and would like it to arrive at nine the next morning. She also thinks about sending one announcement to everyone who toured a property.

The BoldTrail plugin for Claude can send a text or an email to a contact, but neither of Hana's plans fits its limits. Texts and emails are sent immediately, pending her review and approval. Scheduling texts and emails is not currently supported, so she cannot set the message for nine o'clock; she can ask Claude to send it in the morning and approve it then. Bulk messaging is not available either, so the plugin cannot send the announcement to the whole group as one bulk message.